A lawyer newly moved into product work wants to see what a good one-minute answer to a product team reads like at each level of concern.

The sample replies in the `is-this-a-problem` skill, from the product-legal plugin in Anthropic's `claude-for-legal` repository, illustrate all three of its verdicts:

```
✅ Fine — adding an analytics event is an FYI here as long as it's covered by
the existing privacy policy categories. This one is.
```

```
⚠️ Needs a PIA — new data collection for [category]. Usually takes a day.
Want me to kick it off?
```

```
🛑 Hold — "train on customer data" triggers a bunch of things. What did the
customer agreement say about data use? Let's pull it before anyone promises
this to the customer.
```

The Fine reply states its condition, which is coverage by existing privacy policy categories. The middle reply names the work, a PIA. The Hold reply asks for the customer agreement's data-use terms before anyone promises anything to the customer.